**What an MCP server confirms before it acts**

Before acting for an agent in a self-hosted Claude Managed Agents deployment, an MCP server establishes who issued the access token, whether it has expired, what scope it holds and which audience it was made for. Either verification or introspection of the token is acceptable. No token may appear in a tool's results or description. These duties fall on the owner of any MCP server in the workload authorization grant flow.